**Keeping a preferred model means dropping the token**

A developer may want to retry a refused Claude request on a model that isn't a permitted fallback for that refusal. The choice is then between the model and the credit: either send the retry without the token, or move it to a permitted fallback model and keep the token. Sending the token to the unpermitted model yields a 400 error from the fallback credit beta (`fallback-credit-2026-07-01`), ``fallback_credit_token: is not valid for model `{model}` ``.